An application deployed to several clouds cannot reuse a single dated string for Claude Haiku 4.5. Where the Google managed offering of Claude Models on Google Cloud serves the request, an `@` precedes the date, giving `claude-haiku-4-5@20251001`. Amazon Bedrock's `bedrock-runtime` endpoint wraps the ID in `anthropic.` and `-v1:0`, producing `anthropic.claude-haiku-4-5-20251001-v1:0`, and an inference profile prefix like `us.` or `global.` has to be added to call it. The version with hyphens throughout and no extra prefix or suffix, `claude-haiku-4-5-20251001`, is the Claude API's ID.